**Q: More than 2 minutes after renewing our self-issued certificate on a Claude Enterprise MCP tunnel, there's no reload line. How do I tell bad files from files the proxy never noticed?**

The `mcp-proxy` log separates the two.

If it shows `reload cert failed` with no reload after it, the proxy is still serving the old certificate. Correct the files.

If it shows neither `TLS certificate reloaded` nor a failure, the proxy didn't see the files. Check that you wrote them to this install.

One Docker Compose case differs: when the log has no failure and you replaced the files with `mv` or `install`, create both containers again, and they start with the new files.